Two groups of systems supply the data for an alternatives review in Claude for Financial Advisors, Anthropic's plugin for advisors. The portfolio platform (Orion Connect, Addepar or Envestnet) provides the liquid book and the IPS target, meaning the investment policy statement target. From iCapital, Addepar and CAIS come the alternative holdings: positions, NAV against commitment, amounts called and unfunded, contributions, distributions, subscriptions, redemptions, lockups, and the IRR, TVPI, DPI and RVPI that each platform itself reports. The skill that puts the two side by side is alts-brief.